**Which Jaz Accounting tools deal with accounts?**

The Jaz Accounting plugin's listing in the Claude marketplace includes five tools for accounts:

- `list_accounts`
- `search_accounts`
- `create_account`
- `update_account`
- `bulk_upsert_chart_of_accounts`

By their names, the first two list and search accounts, the next two create and update an account, and the last performs a bulk upsert (insert or update) on the chart of accounts. Alongside these, the listing shows `get_organization` and `get_my_context`, which are the first two entries in its tool list. Jaz Accounting loads operations on demand, according to its listing, so these tools are reachable without all 358 operations being loaded at once.